**The three-failure safeguard in Superpowers debugging**

Superpowers, a skills plugin for Claude Code, builds a safeguard into its systematic debugging methodology. According to the plugin's Claude marketplace listing, three failed fix attempts trigger an architectural review. The safeguard sits alongside the methodology's four phases, which are root cause investigation, pattern analysis, hypothesis testing and implementation.